**How do I get readable text in Claude's thinking blocks?**

*I'm new to the Claude API. I want my console log to show what `claude-opus-5-6` is reasoning about while it uses my tools. Which setting makes sure there's something to print?*

Set `display` to `"summarized"` inside the `thinking` parameter of your Messages API request. Thinking blocks are the content blocks of type `"thinking"` in a response, and this setting gives them text to print. In the Python SDK:

```python
response = client.messages.create(
    model="claude-opus-5-6",
    max_tokens=16000,
    thinking={"type": "adaptive", "display": "summarized"},
    messages=[{"role": "user", "content": "How long do 140 units last at 45 a week?"}],
)
for block in response.content:
    if block.type == "thinking" and block.thinking:
        print(block.thinking)
```

Note that `display` sits next to `type` in the same dictionary. The text itself is in each block's `thinking` field.